# Three clocks that can cut an MCP Task short

Claude Managed Agents (beta, header `managed-agents-2026-04-01`) lets an MCP server run a tool call as an MCP Task, a long-running call that can outlast the usual time limit for an MCP tool. The agent carries on with other work meanwhile, and the script that made the call gets the result when the task ends. That result only arrives if the task finishes before one of three clocks runs out.

| Clock | Where it applies | Length | What happens |
| --- | --- | --- | --- |
| Call time limit | Any call that becomes an MCP Task | Up to 24 hours | Anthropic's server closes the call with an error result |
| Reauthentication | Claude Platform on AWS | 6 hours after the last user event | The session goes idle with an error |
| Reauthentication | First-party Claude Managed Agents | Possible once the session is several days old | The session goes idle with an error |

**The 24-hour ceiling.** When a call hits this limit, the MCP server receives no cancel request. The job may go on to complete there even though the call is already closed with an error.

**The AWS clock.** It counts from the most recent user event, so a `user.message` sent before the 6 hours pass keeps the session from going idle. That message does not reauthenticate a subagent's thread, which is why a long MCP Task on AWS should run on the primary thread.

**The first-party clock.** Here the risk comes from the age of the session. A long MCP Task should be started in a new session rather than in one that has existed for days.

On either platform, reauthentication that comes due before the task ends leaves the script without the task's result.